Promotional mail tends to pile up faster than a person can unsubscribe, and clearing it message by message takes many clicks. A quicker route is to have an assistant read through Gmail, pick out the retailer offers, marketing messages, newsletters and automated notices, and gather them into one reviewable list. The person looks over that list and chooses which groups to remove in a single bulk deletion. The Anthropic product that does this scanning and flagging is Claude in Chrome, the Claude extension for the Chrome browser.